The `--patterns` mode of `/client-comms-log`, a skill in Anthropic's legal-clinic plugin (anthropics/claude-for-legal), scans a communications log for five concerns. It looks for client calls or emails with no response entry; follow-ups with a due date and no later entry resolving them; language or accommodation issues, checking whether outgoing communications were in a non-English-speaking client's language; client tone shifting toward frustration or distress; and long stretches without contact on an active case. The skill calls this a supervision tool: clinical professors running it across their cases see which students might need support.